# Worked Example: Learning How an Engineering Team Works

Suppose Claude is customizing a plugin for an engineering team and has knowledge MCPs configured, so it can search the organization's context. It follows the query patterns in `search-strategies.md`, the reference file of the cowork-plugin-customizer skill in Anthropic's knowledge-work-plugins repository.

**Where the code lives.** For source control, the reference suggests two searches:

```
"GitHub" OR "GitLab" OR "Bitbucket"
"pull request" OR "merge request"
```

Claude reads the results for repository links and CI/CD mentions. In this example, the links point to GitLab.

**Where the work is tracked.** Project management also has two suggested searches:

```
"Asana" OR "Jira" OR "Linear" OR "Monday"
"sprint" AND "tickets"
```

Here the evidence to look for is task links and project board mentions. The example team's task links lead to Linear.

**How the team works.** With those two tool names found, Claude turns to organization values, the details particular to this company. For team conventions the suggested searches are:

```
"story points" OR "estimation"
"workflow" OR "ticket status"
```

The reference directs attention to engineering process docs for this category.

**What channels and teams are called.** A single query covers channel and team names:

```
"standup" OR "engineering" OR "releases"
```

Claude examines these results for channel naming patterns.

After seven queries across four categories, Claude has looked for the team's source control tool, its project management tool, its conventions, and its channel and team names.